**My AI security server's logs show the same denied text arriving over and over from one chat. Is Anthropic retrying the request?**

More likely you're seeing the user's follow-up messages. With Inference hooks, the Claude Enterprise feature that asks your organization's AI security server for an allow or deny verdict before inference, each request includes the whole conversation. A message you denied earlier is therefore sent again with every later message in that chat. If your server evaluates the entire transcript, it finds the same content each time and denies those later requests too. The cycle ends when the user removes the denied content from what the app sends next. That includes any file Claude would read again, so fixing only the message text might not be enough.